Custom tools, meaning tools you declare yourself with JSON Schema, are the one category that a Claude Managed Agents (beta) client executes. The trigger is an `agent.custom_tool_use` event arriving on the session's event stream. This differs from a Messages API loop, where the code iterates `tool_use` content blocks, runs each tool, and sends `tool_result` messages back in the next request. Built-in tools need no such handling because they run automatically in the session sandbox.